A contractor is writing a Windows inspection app for a factory. An expert in another city should be able to steer the camera on the shop floor, the session has a password, and the plant's network sends traffic through a proxy. She wants the list of types that deal with these situations.

The Zoom Video SDK for Windows groups six classes as handlers. `IZoomVideoSDKCameraControlRequestHandler` deals with camera control requests, and `IZoomVideoSDKRemoteCameraControlHelper` covers remote camera control. `IZoomVideoSDKPasswordHandler` is the password handler. On the network side, `IZoomVideoSDKProxySettingHandler` covers proxy settings and `IZoomVideoSDKSSLCertificateInfo` holds SSL certificate info. The sixth, `IZoomVideoSDKRecordingConsentHandler`, covers recording consent.

Two of the six names do not end in `Handler`: one ends in `Helper` and one in `Info`. The grouping comes from the Windows API reference in the partner-built Zoom plugin of Anthropic's knowledge-work-plugins repository.